**What risk detection is and where it runs**

Risk detection is a feature of self-hosted Claude Managed Agents. It checks sessions from the last 28 days, only for the agents that an administrator selected, and flags the sessions that look risky.

Four inference providers support it: the Claude API, Amazon Bedrock, Claude Models on Google Cloud (Google managed), and Microsoft Foundry. Two of them can need extra setup:

- On Claude Models on Google Cloud (Google managed), the organization policy `constraints/vertexai.allowedPartnerModelFeatures` must allow `publishers/anthropic/models/claude-haiku-5-5:structured_outputs`.
- On Microsoft Foundry, you map the model ID when the name of your deployment is different from the model ID.

Certain server setups rule the feature out. It is unavailable when you use your own authorization service, when the server is set up for several tenants, and when the server is set up to reject calls with no workspace. The `gateway` value of `inference.provider` behaves differently: the **Risk detection** page still shows up, yet each check fails immediately.

Whether the server offers the feature is governed by the setting `risk_detection.serve`, whose environment variable is `CMA_RISK_DETECTION__SERVE`. Left unset, it is on if the server can run risk detection. A value of `false` turns the feature off.

Three limits bound the work. A reviewed session can be at most 28 days old, very large sessions are skipped by checks, and spend is limited to $2,000 USD a day at list prices.